An External Storage is Anthropic's record of a bucket that an organization plans to use for customer-owned storage, the Enterprise Frontier Safeguards (beta) feature that keeps a workspace's Sealed Safety Data in the customer's own cloud account. For Google Cloud Storage, you create one by registering the bucket with the Admin API. The Claude Console shows the same record under the name "storage destination." Registration leaves Google Cloud untouched. What it does is give the Claude Console the values it needs to fill in the Terraform commands, and the Terraform run is what creates the bucket.